**A skill picker that stops partway**

Teachers using a lesson-planning assistant report that its menu shows only some of the district's guides. The developer, Noor, sends one catalog request to the Model Context Protocol (MCP) server and displays whatever comes back.

The likely cause is pagination in `skills/list`, defined by the MCP Skills Extension (SEP-2640, created 2026-04-23). It mirrors the base MCP list methods. The request accepts an optional `cursor`, and when a result includes `nextCursor`, the client passes that value back to retrieve the next page. Noor loops for as long as results include `nextCursor`.

She needs no logic for merging halves of a skill, which is a directory with a `SKILL.md` and its supporting files. An entry is atomic, so a skill's `resources` set is never split across pages. A server may also return a deliberately partial listing. SEP-2640 is Final and historical, with later changes recorded in the current specification.